When retrieving a nonexistent Claude Managed Agents agent with the `ant` CLI, you may want just the error's message in place of the full response body. The shortened output has two lines, the usual status line and then the message without quotes:

```text
GET "https://api.anthropic.com/v1/agents/<id>": 404 Not Found
Agent not found.
```

To get this, select the `error.message` field with `--transform-error` and add `--raw-output`:

```bash
ant beta:agents retrieve --agent-id <id> --transform-error error.message --raw-output
```